**Q: I thought sharing in the Zoom Video SDK for Linux was just one start call and one stop call, with no way to share custom content. Am I wrong?**

You are. The share helper, an `IZoomVideoSDKShareHelper` obtained from `getShareHelper()`, has more than that. In addition to `startShare()` and `stopShare()`, the Zoom plugin's Video SDK Linux guide lists `startSharingExternalSource(shareSource)`, which shares an external source that you pass in. It also lists `isSharingOut()`, which returns a bool that the guide stores in a variable named `isSharing`.

```cpp
IZoomVideoSDKShareHelper* share = video_sdk_obj->getShareHelper();
share->startShare();
share->startSharingExternalSource(shareSource);
share->stopShare();
bool isSharing = share->isSharingOut();
```